**First time writing a Claude Code slash command. I figure I should fill in all the frontmatter fields up front, yes?**

The advice in the command-development skill of Anthropic's plugin-dev plugin runs the other way: begin without frontmatter, the YAML settings block at the top of the file, and add complexity gradually. That is one of its seven tips for writing simple commands. The other six are:

- Start basic, with a single responsibility and a clear purpose.
- Test incrementally, verifying that each feature works.
- Pick a descriptive name that indicates the command's purpose.
- Always document arguments with `argument-hint`.
- Provide examples by showing usage in comments.
- Handle errors by considering missing arguments or files.